The Message Batches API gives Claude Opus 4.8 a higher output limit than the synchronous Messages API does. Synchronous requests are capped at 128K output tokens. Batch requests can reach 300K output tokens, a beta capability that requires the `output-300k-2026-03-24` beta header. Batch API requests are also billed at a 50% discount, which applies to both input and output tokens.